**Asking a warehouse for today's date or the current time**

Getting the present date or time depends on the database. On Redshift the choices are `CURRENT_DATE`, `GETDATE()` and `SYSDATE`. On BigQuery they are `CURRENT_DATE()` and `CURRENT_TIMESTAMP()`. Snowflake has those same two plus `SYSDATE()`, written with parentheses where Redshift's version has none. PostgreSQL offers `CURRENT_DATE`, `CURRENT_TIMESTAMP` and `NOW()`. This dialect-by-dialect list comes from the sql-queries skill, part of the Data Analyst plugin in Anthropic's GitHub repository anthropics/knowledge-work-plugins.